`png` and `rgba` bytes are the forms in which a Claude Code mod must pass a picture for its `Image` element to draw inside tmux. A `file` path shows the `alt` text there instead. This requirement belongs to the mod's author. A person using a mod they didn't write, who meets every other tmux requirement and still sees `alt` text, should ask the author to check how the picture is passed.